**Q: I came across something called DeepIP while browsing the Claude marketplace. What is it, and what does it add to Claude?**

DeepIP describes itself as an AI patent intelligence platform. Its connector appears in the Claude marketplace on claude.com under the tagline "Patent search, file history, and litigation tools." Once it is added, Claude gains search and retrieval over patent and IP-legal sources, where IP stands for intellectual property. According to the listing, those sources include patents, prosecution file histories and cited prior art, non-patent literature, telecom standards, USPTO PTAB decisions, German federal case law, and IP-office examination guidelines and manuals. The connector only finds and fetches material, since each of its tools is read-only retrieval. Using it requires signing in with a DeepIP account.